Handling `response.content` correctly becomes critical once a Claude API agent relies on server-side summaries of its earlier context. Those summaries are for conversations that are likely to hit or pass the context window limit. The work happens on the server, and its result is placed in a dedicated block called a compaction block. The pattern that produces the block is compaction, and a developer adopting it should check the agent's `response.content` handling.